A typo sits in the headline of Callum's event-registration mockup, and a button is slightly too low. Writing a paragraph to Claude about two tiny fixes feels slower than doing them himself.

Claude Design lets him edit directly on the artboard, the frame on the canvas that holds a screen:

- Click an element to select it.
- Double-click text to retype it, which handles the typo.
- Drag an element to move it, which handles the button.
- Use the toolbar to add text, notes, shapes and new artboards.
- Look at Properties for the settings of the selected element.

His edits save as he makes them. If Callum wants to change one of the product's real components, which appear exactly as they are in the code, he asks Claude instead.